**Decision guide: choosing a Claude model for a knowledge-work task**

These rules follow Anthropic's guidance of November 12, 2026. Effort refers to a setting whose higher levels make the model think longer and cost more.

**If the task is short and narrow, choose Claude Haiku 5.5.** It is Anthropic's fastest and least expensive model, made for quick lookups and high-volume jobs like summaries and data sorting. Because it is the first Haiku model with effort controls, you can request a more careful pass without changing models. Longer analysis belongs on Claude Opus 5.5.

**If the task is well scoped and has a clear brief, choose Claude Sonnet 5.5.** Anthropic says that it is faster and cheaper than Opus 5.5 for such work, for example turning finished notes into a polished document or building a deck from a slide template. The saving shrinks at higher effort, where Sonnet 5.5's cost per task approaches that of Opus 5.5. Consider switching to Opus 5.5 if you keep pushing Sonnet 5.5 to Extra high or Max effort.

**For most knowledge work, start with Claude Opus 5.5.**

**If a project's scope and complexity call for more, move to Claude Fable 5.2.** Anthropic positions it for the most ambitious, open-ended technical work in fields like coding, finance, and the sciences. It also suits the most demanding reasoning and long-running work, such as deep multi-step research, or coding handed to a large team of subagents that run for hours.

**If the result disappoints, on any model, work in this order.**
1. Try a higher effort setting on the same model.
2. Move up a model if Claude had the context, clearly tried, and still got it wrong.